**Spotted what looks like a typo in some Ruby code for Claude: one line says `Anthropic::Model` and another says `Anthropic::Models`. Which one should I fix?**

Neither, since both spellings are correct in the Anthropic Ruby SDK. The singular `Anthropic::Model` holds the model constant that you send in the request, `Anthropic::Model::CLAUDE_OPUS_5_6` for Claude Opus 5.6. The plural `Anthropic::Models` holds `TextBlock`, the class of a text block in the reply's content.

```ruby
message = client.messages.create(
  model: Anthropic::Model::CLAUDE_OPUS_5_6,
  max_tokens: 1000,
  messages: [{ role: "user", content: "Explain tides briefly." }]
)

message.content.each do |block|
  puts block.text if block.is_a?(Anthropic::Models::TextBlock)
end
```

Here `client` comes from `Anthropic::Client.new`. The singular name appears where you choose the model, and the plural name appears in the `block.is_a?` check inside `message.content.each`.